Supporting one kind of resource notification does not oblige a Model Context Protocol (MCP) server to support the other. Under version 2026-07-28, a server that only reports changes to its resource list declares `{ "resources": { "listChanged": true } }`, while one that only handles subscriptions to individual resource updates declares `{ "resources": { "subscribe": true } }`. A server offering every resource notification turns on both `subscribe` and `listChanged` in the `resources` field of `ServerCapabilities`:

```json
{ "resources": { "subscribe": true, "listChanged": true } }
```